# Troubleshooting Managed Agents sessions in the PHP SDK

These entries cover Claude Managed Agents sessions started through `$client->beta->sessions`.

## I am not sure which trace URL belongs to my session

A session's trace is at `https://platform.claude.com/workspaces/default/agents/sessions/{session_id}`. The `default` segment is correct only when the API key belongs to the Default workspace. For a key in another workspace, put that workspace's ID in its place. The session ID is the `id` of the object returned at creation:

```php
$session = $client->beta->sessions->create(
    agent: ['type' => 'agent', 'id' => $agent->id, 'version' => $agent->version],
    environmentID: $environment->id,
    asyncTools: ['type' => 'enabled'],
    title: 'Quickstart session',
);
echo "Trace: https://platform.claude.com/workspaces/default/agents/sessions/{$session->id}\n";
```

Here `$agent` and `$environment` are objects created earlier with `agents->create()` and `environments->create()`.

## A tool call is waiting

Check the permission policy. Under `auto`, a call can pause for your approval, and your event-stream loop has to reply. A paused call arrives as an `agent.tool_use` or `agent.mcp_tool_use` event whose `evaluatedPermission` is `ask`. For runs that nobody monitors, reply `deny`. Do not solve the wait by sending `allow` to all paused calls.

## I updated the agent but still pass the old version

An update that changes the agent yields a new version, reported on the returned object:

```php
$updatedAgent = $client->beta->agents->update(
    $agent->id,
    version: $agent->version,
    system: 'You are a helpful coding agent. Always write tests.',
);
```

Use `$updatedAgent->version` in the session's `agent` argument when you want the changed agent.